**How large an Artifact version ZIP can be**

Three numbers bound a ZIP archive of an Artifact version from the Claude Compliance API. The included files total no more than 1 GiB, measured by `size_bytes`, their size before compression. No listed file exceeds 32 MiB. The count of listed files, included and left out combined, is capped at 21,000. In the archive's index, `files.json`, the 1 GiB total applies to `files` alone, while the count and per-file size cover both `files` and `omitted_files`.